**`updated_at` on a telemetry destination**

`updated_at` is the time of the last change to the configuration or state of a Claude API telemetry destination, an OpenTelemetry endpoint registered for an organization. Changes to `delivery_health`, the recent delivery results, don't affect it. Adding or removing a single workspace on the destination's list doesn't affect it either, but an update that changes the list does. An update that sets a header value always changes `updated_at`, even when the value is the same as before.